**Finished subagents in the `/tasks` list**

The `/tasks` list in Claude Code keeps a background subagent that completes for 30 seconds, or longer if you messaged it. The entry is marked done and sorted below work that is still running. If the subagent's detail view is open when it finishes, the view stays open. Subagents that fail, or that you stop, leave the list.